Two agents on the same self-hosted Claude Managed Agents server can differ in which web content they are able to read. Enabling `web_search` and `web_fetch` makes the tools available to agents, and from then on what a given agent can read is governed by that agent's own web search and web fetch restrictions. The hosted service behaves the same way.